**Questions and answers: trusting a long Claude Code run that you didn't watch**

*My background run ended with a progress summary, but several items were still open. How do I prevent that?*

Set a goal. Claude sometimes ends a turn this way in long background runs, and the `/goal` command addresses it. You state a condition:

```text
/goal all tests in tests/auth pass and lint is clean
```

A separate model checks the conversation against the condition after every turn, and Claude keeps working until the condition is met.

*Should I use `/goal` in every session?*

No. When you are in the session yourself, you rarely need it. Its value is in long runs that continue in the background.

*Claude wrote "All tests pass." Is that enough?*

That sentence tells you very little. Ask Claude for evidence, meaning the command it ran together with the output, or the screenshot if the check was visual. This applies whichever kind of check you set up. When you weren't watching the session, you have no other evidence.

*Wouldn't it be safer to rerun the tests myself?*

Reading the output that Claude shows you is faster than running the check again, so start there.

*The tests and the typecheck pass. What could still be wrong?*

Some problems get past both. Once Claude says it is done, run `/verify` in the session. The command has Claude build and run the app and look at the result, which is how those problems get caught.